**Q: What do I put in the `tool_result` for `web_search`?**

Nothing, because you never build a `tool_result` block for it. `web_search` is a server-executed tool on the Claude API, which means that Anthropic runs the code. The four server-executed tools are `web_search`, `web_fetch`, `code_execution`, and `tool_search`.

For any of these, your part is to enable the tool in the request, and the server handles execution. The `tool_result` block is how your application reports output from client-executed tools, the ones your own code runs. Those include tools you define yourself and Anthropic-schema tools such as `bash`. Since your code doesn't run a web search, a fetch, a code execution, or a tool search, it has no output of its own to report.